Tomasz maintains a large repository at an insurance software company. Each folder has its own conventions, some changes are risky, and much of what the team knows lives only in senior engineers' heads. He wants Claude Code to work with that knowledge.

Anthropic's "Claude Code: Advanced" workshop addresses this under the topic "Context that compounds," part of its focus on engineering the context Claude works with. The topic has three parts. It teaches "CLAUDE.md done right," including nested, per-directory memory, which matches his folder-by-folder conventions. It covers Plan Mode for high-stakes changes. It also covers skills, which Anthropic says "turn your team's tribal knowledge into something Claude just knows."

As a daily Claude Code user, Tomasz can study all three in the 90-minute hands-on session.